A mouse immunologist's RNA file and protein file list slightly different cells, and he wonders what gets filtered out before modeling and whether mouse gene names are handled.

The `analyze_citeseq` pipeline, from the totalVI CITE-seq reference in the scvi-tools skill of Anthropic's Bio-Research plugin, first keeps only cells present in both modalities:

```python
common_cells = adata_rna.obs_names.intersection(adata_protein.obs_names)
adata = adata_rna[common_cells].copy()
adata_protein = adata_protein[common_cells].copy()
```

It then puts the protein matrix in `obsm["protein_expression"]`, since totalVI expects protein data in `obsm`, and the names in `uns["protein_names"]`. Mitochondrial genes are flagged by the prefixes MT-, mt- and Mt-, which covers both human and mouse. Two filters follow:

```python
adata = adata[adata.obs['pct_counts_mt'] < 20].copy()
sc.pp.filter_genes(adata, min_cells=3)
```

Cells stay when `pct_counts_mt` is below 20, and genes stay when found in at least 3 cells.